The `docx` library is what the Resume Generator demo uses for Word document generation. Resume Generator is a Claude Agent SDK demo in the anthropics/claude-agent-sdk-demos repository that researches a person with web search and writes a resume. The library is used from a JavaScript file that the demo generates, and the result is a `.docx` file.